A nanny keeps losing track of the extra hours she works and is unsure whether her paychecks add up. She asks whether the support app she uses will help with that. For Ask Aya, the National Domestic Workers Alliance's (NDWA) AI tool built on Claude, Alistair Stephenson, NDWA's Chief Strategy and Impact Officer, told Anthropic the organization was exploring a broader set of features that directly benefit care workers in the day-to-day reality of their work. His list included tools for documenting hours, understanding pay, preparing for hard conversations, contracts, benefits navigation, career growth, and on-the-job decision support. The first two match the nanny's problem closely. Stephenson described these as features under exploration, so she should not assume they were already available when he spoke.